Every progress update in async tools on the Claude Messages API costs a request and a response from Claude. A progress update is a late `tool_result` with `status: "running"` that carries partial output from a slow call. Since the updates are not free, an application should collect the output that arrives between requests and send it as one block. A message holds one result per call, and joined text outputs are separated by a line break.